Shachar Hirshberg, co-founder and CEO of Artemis Security, said in "The Claude Code guide for startups" (August 20, 2026): "Everyone's racing to build AI products. Far fewer are rebuilding how their company actually runs. The second one is the bigger unlock." He described Artemis Security as running as an AI-native company, "not a company that happens to use AI," and said this raises its velocity and allows it to help customers stop attacks at machine speed.